Noah works on a recipe app in TypeScript and is tired of typing nested JSON to tell Claude which inputs each of his functions accepts. He wants something shorter that fits his language.

The Claude TypeScript SDK includes a beta tool runner, which handles the loop of Claude requesting a function call and receiving the result. Its recommended helper is `betaZodTool()`, which describes each tool with a short schema written in Zod. Zod is a TypeScript library for declaring and validating the shape of data. The helper needs Zod 3.25.0 or later, which a fresh install provides:

```bash
npm install zod
```

He then imports the helper from the SDK and `z` from Zod:

```typescript
import { betaZodTool } from "@anthropic-ai/sdk/helpers/beta/zod";
import { z } from "zod";
```

If his project already pins a Zod version below 3.25.0, he has to upgrade it first. Each Zod schema replaces a handwritten JSON schema and also validates the input Claude sends.